Joining a Zoom session from WPF takes two steps in order, according to the SDK wrappers guide in the partner-built Zoom plugin. Initialization comes first, pointed at `.\sdk\x64\bin`, and the join is attempted only if it succeeds:

```csharp
bool initialized = _sdk.Initialize(@".\sdk\x64\bin");
if (initialized)
{
    _sdk.JoinSession(
        sessionName: SessionNameTextBox.Text,
        token: JwtTokenTextBox.Text,
        userName: UserNameTextBox.Text
    );
}
```

Session name, JWT token and user name are each read from a text box. Here `_sdk` is the `ZoomSDKManager` wrapper object, and the lines sit inside the `JoinButton_Click` handler.